**I've been building on Runway for a while and some of my tasks keep failing. A colleague said the Runway Dev plugin in the Claude marketplace only hands out integration advice and can't show me anything from my own account. Is that right?**

Your colleague has only part of the picture. The Runway Dev plugin does give guidance on integrating video, image and audio generation with the Runway API and official SDKs, but it also connects to your Runway Dev account. With that connection in place, you can inspect task errors, which is the capability that bears on your failing tasks. The same connection lets you inspect the models that are available.